When the Claude Security plugin's GitHub Action runs its scan, four locations come ready-named: a helper scripts directory, a report specification, a patch products contract and a brief for a patch's researcher. All four sit below `${CLAUDE_PLUGIN_ROOT}`, get substituted at invocation, and are meant to be used verbatim. Their labels are SCRIPTS, REPORT SPEC, PATCH SPEC and PATCH REVIEW BRIEF, and the skill that declares them is `ci-review`, whose file in anthropics/claude-plugins-official is `plugins/claude-security/skills/ci-review/SKILL.md`.